**Q: We've run support queues for years, and tickets often get worse after the first triage. Does Anthropic's customer-support plugin say when a priority should go up?**

It does. The plugin's ticket-triage skill tells Claude to bump a ticket's priority up automatically on any of five triggers:

1. The customer has been waiting longer than the SLA (the service-level expectation for that priority) allows.
2. Multiple customers report the same issue, meaning a pattern has been detected.
3. The customer explicitly escalates or mentions executive involvement.
4. A workaround that was in place stops working.
5. The issue expands in scope, with more users, more data or new symptoms.

Priorities in the skill run from P4 (Low) up to P1 (Critical).